**Q: I'm estimating API traffic. How many requests does one 4-minute test run take with async tools on the Claude Messages API?**

Three in the typical flow, for example a coding agent on `claude-opus-5-6` with a `run_tests` tool and the wait tool declared:

1. You send the user's task. Claude calls `run_tests`.
2. Right away, you add a result for `run_tests` with `status: "running"`. Claude says that the tests are running and calls `wait`.
3. Four minutes later, when the tests finish, you add a result for `wait` and a second result for `run_tests` with the outcome. Claude reports which test failed.

The last message of request 3:

```json
{ "role": "user", "content": [
  { "type": "tool_result", "tool_use_id": "toolu_02", "content": "A result arrived." },
  { "type": "tool_result", "tool_use_id": "toolu_01", "content": "227 passed, 1 failed: test_login" }
] }
```

If Claude calls other tools during the run, answering them adds requests.